`managed-agents-2026-04-01` is the beta header that applies to self-hosted workers in Claude Managed Agents. The feature has beta status on both the Claude API and Claude Platform on AWS. Managed Agents is not eligible for zero data retention (ZDR), with an exception for self-hosted Managed Agents under Legacy ZDR. Sessions are stateful resources, and their transcripts persist until you delete them.